CMEK setup and CMEK taking effect are not necessarily the same moment. With customer-managed encryption keys, an organization's key might become effective some time after it is set up. This matters for Security posture attestations in claude.ai, which record how the organization stands on a security control. A comment, the written answer saved with an attestation, stays under Anthropic's key if it is saved in the interval between setup and the key taking effect.